**When every sensitivity cell shows the same number**

Identical values across a leveraged buyout sensitivity table mean the formulas are not varying as they should, since each cell is expected to differ. The intended construction is an explicit formula in each cell that points to the table's headers with mixed references, such as `$A5` for the row input and `B$4` for the column input. Excel's DATA TABLE function is avoided because it may not work with the Python library openpyxl. This advice comes from Anthropic's lbo-model skill, in the model-builder agent plugin of its financial-services GitHub repository.